The Atlassian MCP plugin for Claude Code covers several kinds of work in Atlassian Cloud products such as Jira and Confluence. According to its Claude marketplace listing, users can search their organization's knowledge base, create and manage issues, manage sprints, access documentation, generate status reports and automate common workflows. All of these are requested through natural language commands.